While drafting a methods paragraph, a cancer researcher needs to describe in order what the automated cleanup did to her cells and genes. She had used `qc_analysis.py`, the complete pipeline of the single-cell-rna-qc skill in Anthropic's Bio-Research plugin, which runs four steps. First, it calculates quality control metrics: count depth, gene detection, and mitochondrial, ribosomal and hemoglobin content. Second, it applies MAD-based filtering, a permissive outlier detection that uses MAD thresholds for counts, genes and mitochondrial percentage (MT%). Third, it removes genes detected in few cells. Fourth, it generates before/after plots with threshold overlays. The word "permissive" belongs in her paragraph, because the skill's default thresholds intentionally retain most cells to avoid losing rare populations.